Picking a platform for agent sessions that run on your own hosts comes down to two listed options, and beta status comes with either. The feature in question is the prebuilt self-hosted worker of Claude Managed Agents, a process that polls for queued sessions and hands off or runs their work. Its two supported platforms are Claude Platform on AWS and the Claude API.